**Two questions that Inference hooks settings answer separately**

A Claude Enterprise organization that uses Inference hooks makes Claude wait before processing certain content: each checked item is held until an AI security server of the organization's choosing returns a verdict, either allow or deny. Prompts and tool calls are checked by default. Checking uploaded files and their Microsoft Purview sensitivity labels (MIP labels) is in beta.

**Question one: does a deny verdict count?** The **Enforce verdicts** switch and the **Mode** dropdown decide this together. With the switch off, the server is never contacted and nothing is inspected. With the switch on and **Shadow mode** selected, the server receives content and answers, but a deny stops nothing. With the switch on and either **Allow the request** or **Block the request** selected, a deny blocks the request.

**Question two: what happens when no verdict arrives?** This is the job of **Mode**, found under **Failure handling**. **Block the request** fails closed, halting inference when the server can't deliver a verdict. **Allow the request** fails open, passing the request to the model uninspected while the server is unreachable or verdicts time out. The word "allow" in that label describes failures only, so a deny that does arrive is still enforced. **Shadow mode** shares the dropdown but is a rollout tool and not a failure policy.

Files usually follow the same pattern: refused under **Block the request**, let through under **Allow the request**. There are two exceptions. Some failures can cause a file to be refused whichever setting is chosen, even when file checks are off. And if Anthropic can't read whether the organization may use Inference hooks, a file proceeds unchecked under **Block the request**, and the organization's size limit doesn't apply.